The prototype of a bakery's custom-cake order taker has a text box and a Send button, and its developer is unsure which call has to come first.

With Claude Managed Agents (beta), the saved configuration comes first, because a session requires an agent that already exists. Three calls run in this order, each with the header `anthropic-beta: managed-agents-2026-04-01`:

```http
POST /v1/agents
POST /v1/sessions
POST /v1/sessions/{session_id}/events
```

CreateAgent stores the agent configuration, where `model` can be a bare string such as `"claude-opus-5-6"`. CreateSession then opens a session that points to it, for example `agent="agent_abc123"` for the latest version. SendEvents delivers the customer's text as a user message. The matching Python and TypeScript methods are `client.beta.agents.create`, `client.beta.sessions.create` and `client.beta.sessions.events.send`, and the SDK sets the beta header on them.